Claire, new to a telepresence startup, has a signed token and must make her Linux app prove its identity, learn the outcome and later sign out. She wants to know which calls do this.

They belong to `IAuthService`, the authentication interface of the Zoom Meeting SDK. The Meeting SDK Linux reference in the partner-built Zoom plugin (anthropics/knowledge-work-plugins) lists seven methods.

Three perform actions and return `SDKError`: `SetEvent(IAuthServiceEvent*)` sets the auth callback, `SDKAuth(AuthContext&)` authenticates with a JWT, and `LogOut()` logs out.

Four report information:

- `GetAuthResult()` returns the auth status as `AuthResult`.
- `GetSDKIdentity()` returns the SDK identity as `const zchar_t*`.
- `GetAccountInfo()` returns account info as `IAccountInfo*`.
- `GetLoginStatus()` returns the login status as `LOGINSTATUS`.

For her tasks, Claire needs `SDKAuth` to authenticate, `SetEvent` or `GetAuthResult` to learn the result, and `LogOut` to sign out.